**What kind of company is OffDeal? I saw it listed as a Claude customer.**

OffDeal is an AI-native investment bank based in North America that helps founder-led businesses sell their companies. The firm pairs bankers with software engineers to offer full-service M&A (mergers and acquisitions) advisory to businesses making $1 to $20 million in annual profit. Anthropic's case study of OffDeal describes that group as the largest segment of the market by deal count, and also as the segment that has historically been the least served. The case study lists OffDeal as a small financial services company using the Claude Agent SDK and the Claude Platform.